**Allowed connector tools for SSH**

**Allowed connector tools for SSH** appears under **Settings > Code** in Claude Desktop on 3P. It is where users remove saved **Always allow** approvals that they gave in Code sessions on an SSH host for tools of servers in the administrator's `managedMcpServers` configuration. Claude Desktop 20.10192.0 or later keeps such approvals across sessions on a host when the connection uses the device's OpenSSH client.